Thirty minutes per ad fell to 30 seconds, according to a January 2026 Anthropic article, after a growth marketer built two tools with Claude Code. One tool handles Google Ads copy: it supports brainstorming and refinement and writes the results to CSV files ready for upload. The other is a plugin for Figma that produces variations of an ad creative in one click. Anthropic's Austin Lau built both within a week of deciding to follow a coworker's Claude Code installation guide.